A board secretary at a small library foundation files the signed AI use policy for the organization's Claude account and asks when anyone should look at it again. Claude Academy's nonprofit tutorial recommends that the admin put a 90-day reminder in the calendar to review it.

Three events justify an earlier review. The first is a change in how Anthropic handles data. The second is a wish to connect a system that holds client or donor data to Claude. The third is a pattern in staff questions: people keep asking the policy owner the same thing, and the policy has no answer. If the fundraising lead proposes connecting the donor database in week five, the foundation revisits the policy then rather than waiting for the reminder.